A volunteer coordinator at a food bank, Tomasz, has only ever asked Claude quick questions. Each week he pieces together a complete job by hand from those small answers, and he wonders how to practice giving Claude the entire job at once.

The place to practice is a step called "Hand off a whole task" in Claude Academy's "claude-for-work" collection, found at academy.claude.com/collections/claude-for-work. Its instruction is short: "Try it on something real. Pick one." The learner selects a single option from the step and applies it to real work.

For Tomasz, that means opening the collection, going to "Hand off a whole task", choosing one option and bringing a job he actually has to finish that week. The step suits him because its subject is a whole task, and because the practice happens on something real.